Claude clicks a button, nothing happens, and a screenshot shows no reason. A script error may be the cause, and the Claude API's browser use tool (`browser_toolset_20260801`) offers a way to read it: a text listing of the tab's logs, warnings, and errors, one entry per line. Since the page decides what those entries say and secrets frequently appear in them, the executor should cut overly long entries and redact credential-like values unwanted in Claude's context. This listing comes from `read_console`, an optional member that you enable in `configs` when your executor implements it and the task needs it.